**`CLAUDE_CODE_DISABLE_STRUCTURED_OUTPUTS` in Claude Code**

`CLAUDE_CODE_DISABLE_STRUCTURED_OUTPUTS`, set to `1`, stops Claude Code from sending two things: the structured-output `output_config.format` field and the `anthropic-beta` value that pairs with it. It is intended for an LLM gateway whose upstream rejects them. Its scope is narrow, because the other pre-release capabilities that `CLAUDE_CODE_DISABLE_EXPERIMENTAL_BETAS` turns off remain on. Claude Code v2.1.288 or later is required.

```bash
export CLAUDE_CODE_DISABLE_STRUCTURED_OUTPUTS=1
claude
```